Estimating what a broken cache costs starts with the model in use. Reads run at 0.025x the input price on Claude Fable 5.2, Claude Mythos 5.2, Claude Fable 5.1 and Claude Mythos 5.1, at 0.05x on Claude Sonnet 5.5 and Claude Opus 5.5, and at 0.1x on Claude Haiku 5.5. Storing the same tokens again in the 5-minute cache is charged at 1.25x input, so dividing gives list-price multiples of 50, 25 and 12.5 respectively. That multiple applies to the affected part of the prefix whenever a Claude API request contains a cache-invalidating change.